`WORKER_PROMPT` is the single template that every worker LLM receives in the Claude Cookbook orchestrator-workers tutorial (Python, December 19, 2024):

```python
WORKER_PROMPT = """
Generate content based on:
Task: {original_task}
Style: {task_type}
Guidelines: {task_description}
Return your response in this format:
<response>
Your content here, maintaining the specified style and fully addressing requirements.
</response>
"""
```

In the sample run, `original_task` stayed identical across workers; only `task_type` and `task_description`, chosen by the orchestrator LLM, varied. Those two fields were enough to shift format, length and tone, yielding a long structured spec sheet, a short emotional narrative and a benefits pitch divided into sections.